**Q: Why would a legal review spreadsheet need to worry about formula injection? It's only contract text.**

The Excel Output Spec of the tabular-review skill, in Anthropic's claude-for-legal corporate-legal plugin, treats counterparty-sourced text as attacker-controlled. Its examples are contract quotes, party names, registered agent data and CLM exports. A cell that starts with a character such as `=`, `+`, `-`, `@`, a tab or a newline will be interpreted as a formula or will break the row structure. For that reason the spec requires Claude to neutralize formula injection before writing any cell, whether the output is Excel, Sheets or CSV.